A paralegal named Ruth keeps an inventory of every tool her firm's assistants can call. She has recorded the eight invention tools in the Lightbringer plugin for Claude and now needs the rest, plus a total to check against.

Lightbringer, which brings patent and invention management into Claude, lists five review and comment tools:

```
list_reviews
get_review
respond_to_review
add_comment
reply_to_comment
```

Four more tools complete the set:

```
search
fetch
check_task_status
whoami
```

Adding these nine to the eight invention tools gives 17 tools in total. The review and comment group goes with the plugin's patent review features, where users list reviews, read documents and comment threads, respond, and add or reply to comments anchored to specific passages. Ruth enters all 17 names in her inventory.